If one organization runs several applications on Claude Managed Agents, which is in beta, it should plan their traffic together, because the endpoints are rate-limited for each organization. The planning needs two per-minute tallies: one for requests that create resources and one for requests that read them. The first tally is compared with the create-endpoint limit of 300 requests per minute, and the second with the read-endpoint limit of 1,200. Beyond these Managed Agents endpoint rate limits, the organization remains subject to its spend limits and usage-tier rate limits.